LegalZoom's plugin in the Claude plugin marketplace reviews contracts and produces an automated risk assessment. It picks out critical clauses and potential issues and rates them using a RED/YELLOW/GREEN risk framework. When a matter calls for professional expertise, the plugin goes a step further and connects the user to LegalZoom's network of licensed attorneys.